**Q: Is there a size limit on Claude Code hook output? And if three hooks fire on one event, do they share it?**

The limit is 10,000 characters, and it isn't shared. The cap applies to a hook's `additionalContext`, `systemMessage`, and `initialUserMessage` strings and to its plain stdout.

Claude Code measures each string on its own, even when several hooks run for the same event. In JSON output, every field is measured separately, so an 8,000-character `additionalContext` and an 8,000-character `systemMessage` in one object both fit. Plain stdout is measured whole. Except for `PreCompact` stdout, a string that goes over the cap is saved to a file in the session directory and replaced with the path and a preview of up to the first 2,000 characters.